**Q: I'm building an activity log for our agent and want to show when it touched memory. What should I pick out of the stream?**

Look at the regular tool events. In Claude Managed Agents (beta), the agent works with a mounted memory store, a persistent document collection exposed as a sandbox directory, through the standard agent toolset. Its reads and writes show up in the session's event stream as ordinary `agent.tool_use` and `agent.tool_result` events, belonging to whichever tool touched the mount.

To recognize memory activity, get the directory from the `mount_path` field on the session's memory-store resource and look for tool calls involving that path. On Amazon Bedrock, stores are accessed through service-run memory tools rather than a mount.